A wildcard such as `*.example.com` or `*` in a list of allowed hosts doesn't name individual servers, so an administrator tests the ones that users actually have Claude connect to. The rest of the inventory consists of the other allowed hosts plus any server that a plugin's command-line tool reaches. Every test is run from the network that users are on. This is how Claude for Government and Claude Desktop on third-party (3P) organizations prepare for the security change announced as "Claude may stop connecting to some older servers".